**A verified namespace and scanned code are different things**

Confirming who published a Model Context Protocol (MCP) server and inspecting that server's code are separate tasks, handled in different places. The inspection of real server code is left to the wider ecosystem of package registries and aggregators. Establishing that a publisher owns the namespace in a server's name, and hosting the metadata that describes the server, is the work of the MCP Registry, the official metadata repository for public MCP servers (still in preview). A listing under `com.example/server` thus reflects a verified domain owner, while code scanning comes from other parties.